**What credentials do the Claude Admin API workspace endpoints take? Full list, please.**

Three kinds are accepted for creating, listing and archiving workspaces and for managing their members:

- A Console Admin API key.
- An access token with the `org:admin` scope.
- A personal key or service account key scoped to the organization. It has the permissions of the user or service account it belongs to.

Any key scoped to a single workspace is rejected, and that includes workspace keys. If your automation runs as a service account, check that its key is scoped to the organization. Claude Platform on AWS and Claude Models on Google Cloud (Anthropic managed) are different: there you use the platform's base URL and credentials.